When Claude Desktop launches the filesystem server, the use of the STDIO transport means that the program executes on the same machine as Claude Desktop. Sentry's official server works differently, running on the Sentry platform and communicating over the Streamable HTTP transport. In Model Context Protocol (MCP) terms, the first kind is commonly referred to as a "local" MCP server and the second as a "remote" MCP server.